In the "Ship Your First Managed Agent" workshop on Claude Managed Agents, edits to prompts, skills and memory seeds take effect on the next dashboard rerun or `check.py` run. A changed prompt becomes a new agent version. A changed skill folder becomes a new skill version. A changed `memory-seed/` becomes a freshly seeded memory store. Sessions that are already running keep what they started with, so the workshop's AGENTS.md says to start a new session to see a change.